`client.beta().organization().claude_tag().bundles().repositories()` handles a Claude Tag bundle's repositories in the Anthropic Rust SDK and is part of the beta API. Its method set is limited to `retrieve(RepositoryRetrieveParams)`, which issues `GET`, and `update(RepositoryUpdateParams)`, which issues `POST`. Both target `/v1/organizations/claude_tag/bundles/{bundle_id}/repositories` and return `BetaClaudeTagBundleRepositories` when awaited. An individual repository ID never appears in that path.

```rust
// params is a RepositoryUpdateParams
// awaiting returns BetaClaudeTagBundleRepositories
client.beta().organization().claude_tag().bundles().repositories().update(params).await
```